Code that inspects a single field can mistake a refused agent turn for a finished one. With Claude Managed Agents, in beta on the Claude API and Claude Platform on AWS, a turn stopped by a safety classifier may show `"end_turn"` as its stop reason type. It may instead arrive with `null` details, the same value that all other turns have. The check is therefore an "or" across both: refused if `stop_details.type` is `"refusal"`, or if `stop_reason.type` is. These fields are found in the session's stream, on the `session.status_idle` event.